**How to give web tasks to the Stagehand plugin in Claude Code**

Stagehand lets a Claude Code user drive a web browser from the conversation with Claude. These steps follow the instructions in its Claude marketplace listing.

**1. Decide which action the task needs.** From the conversation it is possible to navigate pages, fill forms, click buttons, extract data and take screenshots.

**2. Ask in plain language.** The way to use the plugin is to ask Claude to perform the web task. The listing offers five example prompts:

- "Go to https://news.ycombinator.com and summarize the top 5 stories"
- "Open my app at localhost:3000 and test the login flow"
- "Extract all product prices from this e-commerce page"
- "Fill out the contact form on example.com with my details"
- "Take a screenshot of the homepage and check if the hero banner is visible"

Several of these combine an action with a follow-up. The first pairs navigation with a summary, and the last pairs a screenshot with a check on one part of the page. The third and fourth correspond directly to data extraction and form filling.

**3. Enable remote sessions if they are wanted.** Besides local Chrome, Stagehand supports remote browser sessions through Browserbase, which powers the plugin. Turning them on takes two environment variables, `BROWSERBASE_API_KEY` and `BROWSERBASE_PROJECT_ID`, which the user sets.